The `supervisor-review-queue` skill in Anthropic's legal-clinic plugin says of the professor's approval queue that it "is also data." It distinguishes two teaching signals. A pattern in returns, meaning items sent back to a student with a note, is a coaching conversation; the skill's example is "Student X keeps missing the service requirement." A pattern in the professor's edits, such as "Everyone's demand letters are too long," is a `/ramp` update for the next semester.